**Matching thoroughness to the job**

Callum, a sales coordinator at an equipment rental company on Claude Enterprise, spends his morning on one-line subject rewrites and his afternoon on a detailed comparison of three supplier proposals. He uses identical settings for both and wonders whether the small jobs are draining more of his allowance than they should.

The control to look at is the effort level, which appears next to the model name. Higher effort produces more thorough responses, and it also consumes more tokens, the unit in which Claude Enterprise measures usage. Because of that trade-off, the level should be matched to the task.

Callum glances at the label beside the model name before each job. The subject lines don't need extra thoroughness, so lower effort fits them. The supplier comparison is where higher effort justifies its additional token consumption.